Someone watching live metrics, logs or system status through a text-only chat would have to keep asking for the latest state. A dashboard that holds a persistent connection avoids this, since it refreshes what it shows whenever the data changes. For a Model Context Protocol (MCP) server, the way to put such a dashboard inside the conversation is an MCP App, an interactive HTML interface rendered by the host application.